`cache_creation.ephemeral_5m_input_tokens` is found in the `usage` object of a Claude API response, and it includes cache writes that the developer did not request directly. When prompt caching is enabled and a server tool such as code execution runs, the API places its own breakpoint on the tool result with the default 5-minute TTL, and the resulting writes are reported in this field. That is why the field can show writes for a request in which each developer-set `cache_control` marker has a 1-hour TTL.